**FAQ: where a skill in Claude comes from and what state it is in**

**Which skills does Anthropic provide?**
A skill gives Claude specialized knowledge or a workflow. Anthropic's built-in set, open to all users, includes PDF creation and processing, PowerPoint presentation generation, professional Word document creation, and enhanced Excel spreadsheet creation and manipulation.

**Do I need to switch to a built-in skill before asking?**
No. As long as Code execution and file creation is on, Claude determines from your request when a skill is needed. Asking it to "Create a PowerPoint presentation about Q3 results" brings in the PowerPoint skill.

**How is the skills list arranged on Team and Enterprise plans?**
It has three sections: Personal skills, Shared with you, and Organization skills. The first contains skills you created or uploaded yourself.

**Why is a skill under Shared with you turned off?**
Skills from colleagues stay off until you turn them on. The exception is on Enterprise plans, where some arrive already turned on.

**How do I get something from Organization skills?**
This section covers skills published to your organization and skills provisioned by your owner. You install them from the directory instead of enabling them from the list.

**I clicked "Publish to org" and my organization requires review. How do I follow progress?**
"Publish to org" submits your skill to the organization's library on Team and Enterprise plans. The skill displays one of three statuses: pending, changes requested (shown with the reviewer's note), or published. An email tells you when it is approved.

**Is my skill locked during review?**
It isn't. You can keep using your copy and editing it while you wait, and you can withdraw the submission.